**Decision guide: what the morning-plant-pulse dashboard keeps out of its rankings and counts**

Several kinds of record on the Operations Command Center, the dashboard of the morning-plant-pulse skill in Anthropic's Claude for Manufacturing plugin, are shown apart from the main figures. These questions decide where each one goes.

**Is the record's safety status unknown?** It goes under "Blocked — safety status unknown" with its asset, start time and reason. It stays out of both downtime rankings, the totals and the pricing. Above it sit the compute engine's `safety:` lines and any safety-flagged diagnosis records, which precede even the freshness banner.

**Is the downtime classed as `Other`?** Its share is reported as a separate finding. It appears in neither the ranking by minutes nor the ranking by frequency.

**Was a lost quantity left unpriced?** The priced-losses block, which names its rate source, lists each unpriced quantity with the reason.

**Which class is the data finding?** Classes 1 to 5 and class 8 enter the numbered data-problems table and its count, each finding with two or three example rows. Class 6 records follow the table under "Checked, nothing wrong", one line apiece and uncounted.

**Is the exception significant?** All exceptions show their commitment impact, and a significant one receives a single traced reschedule move. That move remains a draft; it is never applied.

**Is a trend value missing?** When a day has no record, is stored as `data_complete: false`, or has a null metric, the Trend line breaks there. No zero is plotted and nothing is interpolated. The table cell says "not computed" or "no run for this day" and gives the reason from the record's `gaps`.